The community manager of a hobby forum spends his mornings comparing new comments with a house rulebook that the brand team wrote in plain English. He approves some, removes some and forwards the unclear ones to a colleague. Comments now arrive faster than he can read them.

The Claude Cookbook guide "Content policy enforcement with Claude" calls this work content moderation: checking content against a written policy before it goes out, then deciding to publish it, reject it or send it to a human reviewer. The content can be user comments, seller listings, ad creatives or marketing campaigns. The guide names the core tension: people write policy in prose, while enforcement must be consistent, cheap and auditable. Its Python notebook resolves this by having Claude compile the prose into rules and extract fields from content, while a model-free rule engine decides the outcome.